A museum exhibit designer wants visuals suggesting wind or unseen currents. Two example philosophies (written concepts later expressed as p5.js code) in the algorithmic-art skill from Anthropic's anthropics/skills repository suit that goal.

"Organic Turbulence" is about chaos constrained by natural law. Its flow fields are driven by layered Perlin noise, and thousands of particles follow vector forces while their trails accumulate into organic density maps. Multiple noise octaves create turbulent regions and calm zones. Color comes from velocity and density, with fast particles bright and slow ones fading to shadow.

"Field Dynamics" makes invisible forces visible through their effects on matter. Vector fields are built from mathematical functions or noise. Particles are born at edges, flow along field lines, and die on reaching equilibrium or boundaries. Only their traces are shown.